`/status-report`, a command in Anthropic's Operations plugin, accepts two arguments. Its argument hint reads as follows:

```
argument-hint: "[weekly | monthly | quarterly] [project or team]"
```

The first argument sets the reporting period, which is weekly, monthly or quarterly. The second names the subject of the report, which is either a project or a team.